A design agency invites freelancers into project channels as Slack guests. Once a freelancer joins, Claude stops answering everyone there, employees included.

The setting responsible is `guest_policy` in the Claude Tag API (beta, Claude Enterprise organizations only). It covers every person in a channel for as long as a Slack guest is present, and it is `{"type": "restrict"}` if no level sets it.

| Value | claude.ai name | Result |
| --- | --- | --- |
| `{"type": "allow"}` | Full access | Claude answers |
| `{"type": "restrict"}` | Restrict | Claude doesn't answer |
| `{"type": "channel_only"}` | Channel only | Claude answers using only Bundles attached to that channel |

The agency picks `allow` or `channel_only` and sends it in the `settings` object of Update Slack Channel. If `channel_only` is unavailable to the organization, that request returns `400`.